Identifying which GitHub pull request to evaluate takes one string in the form `owner/repo#pr_number`: the repository owner, a slash, the repository name, a `#` and the PR number. Anthropic's SAST Evaluation Tool in anthropics/claude-code-security-review, which runs the Claude Code Security Reviewer on that PR, takes this string as a positional argument and requires it. With the placeholder `example/repo#123` standing in for an actual PR, the evaluation is started through the `claudecode.evals.run_eval` module:

```bash
python -m claudecode.evals.run_eval example/repo#123 --verbose
```